When a technology enters a creative process, it acts on the Time, Effort and Resources that the work costs. Claude Academy's course AI Fluency for Creative Work has a term for this action of technology on the three production constraints: Technological Complexity. The course pairs it with Production Constraints, the baseline costs themselves, to form its Production Lens for analyzing creative work.